A verified organization runs a malware-report analyzer on Claude Mythos 5.1. Its platform engineer wants to add Claude Mythos 5.2, hoping to host it through the company's AWS setup and to gain extra throughput by spreading calls over both versions.

Neither hope fits how Claude Platform offers the model. Claude Mythos 5.2 (`claude-mythos-5-2`), which is limited to verified organizations, is available on the Claude API and on Claude Models on Google Cloud (Anthropic managed). It is not listed for Claude Platform on AWS, and any other platform should be confirmed on the model's docs page before the engineer commits.

On throughput, Claude Mythos 5.2 shares one combined rate limit with Claude Mythos 5.1 and Claude Mythos 5. Splitting traffic among the three draws on a single allowance, so capacity should be planned on their total load.